Before recommending a code search add-on to her small game studio, Mei wants to know exactly what it exposes. A teammate asked whether it only searches, or whether it also has anything for outlines, history and differences between file versions, and she would like a complete list to share.

KARP Inspector Lite, the semantic codebase search plugin for Claude Desktop in the Claude marketplace, provides nine tools:

```
search_code
grep_code
file_outline
index_project
reindex_file
file_history
file_diff
project_stats
set_project
```

Mei can answer her teammate from the names themselves: besides `search_code` and `grep_code`, the set includes `file_outline`, `file_history` and `file_diff`, along with `index_project`, `reindex_file`, `project_stats` and `set_project`. Those nine are the full tool list on the plugin's marketplace page.